Priya's logistics team already works inside a Google Cloud project, and she wants a Python script there to summarize shipment notes with Claude. She would rather use the Google account she signs in with every day than arrange a new kind of login.

Claude Models on Google Cloud (Anthropic managed) fits this goal. The service lets her call Claude through her own Google Cloud project, with the work split in two: Anthropic operates the Claude API, and Google Cloud handles access, so she signs in with her Google credentials. After the project has been set up and her account has been given access, a first reply takes a few lines of Python with the `AnthropicGoogleCloud` client. If Priya later wants Claude Code, it can use the same project through three variables in its settings file.